**Which button has `#FAF9F5` text?**

Text in `#FAF9F5` sits on a `#141413` background that changes to `#262624` on hover, inside a `#73726C` border. The logo beside the words is `#D97757`, unchanged from the light variant. A control with this set of values is the dark Claude button, which apps show for signing in with Claude or for Linked billing. Both flows belong to Claude Platform OAuth, prerelease software offered as a Beta Service that might not suit production use.